**Can we just switch on Enterprise Frontier Safeguards for our customers ourselves, or does someone have to sign off?**

Anthropic has to sign off. A company can offer Enterprise Frontier Safeguards (EFS), the beta arrangement in which customers use supported Claude models with safety data in your bucket or theirs, only with Anthropic's approval. Ask your Anthropic account team about it. Companies without an account team contact the Anthropic sales team at https://claude.com/contact-sales.

Check one prerequisite before you ask: if your company hasn't been approved to use EFS itself, apply for EFS first. On Amazon Bedrock, applying and setup follow a Bedrock-specific process.